A new hire at an accounting firm keeps hearing colleagues complain at month-end that two systems show different numbers for what should be the same record, and he wonders what large banks call this problem and who chases it down. In finance, these differences are known as "breaks." Morgan Stanley offers an example, described by Anthropic on December 18, 2026. When Morgan Stanley closes its books each month, finance staff known as controllers trace information across multiple systems to find out why some records don't match. That tracing is the work Morgan Stanley chose to support with AI: it worked with Anthropic to build an agent that helps controllers investigate breaks.